**Pointing the Ruby Foundry client at a different endpoint**

By default, requests to Claude in Microsoft Foundry from the Anthropic Ruby SDK go to an address built from the resource name, following the pattern `https://{resource}.services.ai.azure.com/anthropic/`. When you need some other endpoint, leave `resource` out and give `Anthropic::FoundryClient` the address itself. The environment variable for this is `ANTHROPIC_FOUNDRY_BASE_URL`, and the constructor argument is `base_url`.

```ruby
anthropic = Anthropic::FoundryClient.new(
  base_url: my_endpoint, # your endpoint URL, passed instead of resource
  api_key: "my-foundry-api-key"
)
```